**Any way to pay less for Claude Pro if I know I'll keep it all year?**

*I've been on monthly billing for a while and use Claude most days. I assumed month-to-month was the only option.*

There's an annual option. The Claude Pro plan can be bought as an annual subscription, which is billed once yearly at a discounted rate, so it saves money compared with paying each month. The US monthly price is $20. The trade-off is that you pay for the year in a single charge. To see current pricing for your region before you decide, visit claude.ai/upgrade or check your mobile app store.